A Video SDK App is the Zoom app type for using Realtime Media Streams (RTMS) with the Zoom Video SDK. It is created at marketplace.zoom.us through Develop -> Build App. The `zoom-rtms` skill in the partner-built Zoom plugin (anthropics/knowledge-work-plugins) notes that this app uses its SDK Key and SDK Secret, not an OAuth Client ID/Secret. Two events are then added:

```
session.rtms_started
session.rtms_stopped
```